Vanta's "eval driven framework" is the method the trust management company uses to select AI models. Under it, Vanta runs extensive evaluation tests with golden datasets to find the best solution for a specific customer problem. Its Claude customer case study reports that Claude stood out when Vanta evaluated models in this way for its remediation instructions feature.